**What refinement added to a first-draft threat model**

How a malicious file gets delivered, whether a double-click launches the program, what an attacker reaches after exploitation and how quickly fuzzing finds crashes were all missing from the threat table of a first draft for the `canary` demo program. The refined version added them as T8 (social-engineering delivery), T9 (file-association or handler registration), T10 (post-exploitation blast radius) and T11 (corpus/fuzzing exposure), each tagged "(new)". Both versions of THREAT_MODEL.md came from claude-opus-4-7 on the Claude Agent SDK for Python, in the Claude Cookbook's vulnerability detection agent recipe of April 22, 2026.